An interior-design app has just been acquired. Its team runs a Claude Console organization, the parent company is on Claude Enterprise, and a developer has to produce one monthly view of consumption and spending for both. She expects to learn two reporting interfaces.

A single one serves both: the Usage and Cost Analytics API works for Console and Claude Enterprise organizations alike. Current Anthropic SDK releases expose it here:

```
client.beta.organization.analytics.usage
client.beta.organization.analytics.cost
```

The shared accessor can mislead. `client.beta.organization.analytics` also hosts the Claude Enterprise Analytics API, a different API for Claude Enterprise organizations, called with a scoped key that the primary owner creates in claude.ai rather than an `sk-ant-admin` key. Its being under the same name doesn't make `.analytics.usage` and `.analytics.cost` Enterprise-only, and it doesn't open the Enterprise analytics endpoints to the Console organization.